"Can we go back if it flops?" asked the product lead of a trip-itinerary planner built on Claude Sonnet 4.6. Her engineer wanted to drop the hard-coded number of reasoning tokens and let Claude choose when to think.

The answer is yes while the planner stays on Claude Sonnet 4.6 or Claude Opus 4.6. Both models support adaptive thinking (`thinking.type` set to `"adaptive"`), and both still accept `"enabled"`, the type for extended thinking with a fixed `budget_tokens` budget. Since `"enabled"` requests go through, returning means sending this Python SDK argument again, between turns:

```python
thinking={"type": "enabled", "budget_tokens": 10000}
```

The fallback has limits. Extended thinking is deprecated on these two models, the request after the switch misses the prompt cache, and Claude 4.7 and later models return a 400 error for `"enabled"`, so upgrading to one of them removes the way back.